**How do I choose the "too small to count" improvement number that stops an eval hillclimb on my Claude app? I was going to use something like 0.1 points to be thorough.**

Choose it from your eval's measured noise, not from a wish for precision. That number is delta: under the "until plateau" rule, the loop stops after the target improves by less than delta for K consecutive rounds (K of 3 or more).

Delta must be set above the noise floor, which is how much the score moves between runs when nothing has changed. `/claude-api hillclimb` establishes that floor before the first round. Suppose your scores wander by about 2 points on their own. Then 0.1 is finer than the eval can resolve, and a threshold like that never fires honestly. Pick a value above 2.